Some servers give their code no signed identity token, because there is no identity provider, and some tools ask for a key to be entered. In either case, the credential to use for calling the Claude API from a Claude Console account is a Developer API key. Its reach may cover a single workspace or extend to several, whereas CLI sign-in, Workload Identity Federation and App Attest are each limited to one.